**Q: My personal Claude API key is scoped to the organization, so I figured `ant` wouldn't care about workspaces at all. Right?**

It's the reverse. With a personal key or a service account key that is scoped to the organization, you tell the `ant` CLI which workspace the command runs in. There are two ways to do it. Set `ANTHROPIC_WORKSPACE_ID`, which the CLI picks up automatically, or add `--workspace-id` to the command:

```bash
export ANTHROPIC_WORKSPACE_ID=wrkspc_01...
ant models list

# or per command:
ant models list --workspace-id wrkspc_01...
```

In both cases the value has to be the workspace's ID, which starts with `wrkspc_`. A display name such as "Engineering" doesn't meet that requirement.